Dina Mwale's architecture practice has one Slack workspace. A co-owner disconnected it from Claude, and now Dina opens the admin settings, can't find it under **Connected workspaces**, and wonders how to bring Claude back.

A workspace disconnected from Claude Tag, Claude's Slack integration, drops off that list. Since this was the practice's only connected workspace, the top of Claude Tag admin settings at `claude.ai/admin-settings/claude-tag` reports that it was disconnected from Slack and shows a **Reconnect** button.

Clicking **Reconnect** reopens the pairing dialog, which needs a fresh code. To get one, this message is sent in the Slack workspace:

```
@Claude connect
```

Dina redeems the resulting code in the dialog. If the disconnect's deletion has already run, the new pairing starts without the deleted data.